In JSON form, the feature-lockdown policy for a Zero Data Retention (ZDR) workspace on Claude Platform on AWS has one statement, with `Effect` set to `Deny`, two actions, and one workspace ARN as `Resource`:

```json
{
  "Version": "2012-10-17",
  "Statement": [
    {
      "Effect": "Deny",
      "Action": [
        "aws-external-anthropic:CreateBatchInference",
        "aws-external-anthropic:CreateFile"
      ],
      "Resource": "arn:aws:aws-external-anthropic:us-west-2:123456789012:workspace/wrkspc_01AbCdEf23GhIj"
    }
  ]
}
```

The statement prevents new batches and new file uploads in that workspace. It does not deny getting, listing or deleting files, nor getting, listing, canceling or deleting batches. It also grants nothing, so it belongs beside an Allow policy.